**Q: Minimum files for a Claude Code mod?**

Three. A mod is a plugin directory, and these files are always required:

1. `.claude-plugin/plugin.json`, the plugin manifest. Mods add no required fields to it.
2. `hooks/hooks.json`, whose `modules` array points to your code.
3. The hooks module, which is the mod's entry point, for example `hooks/register.js`.

```
my-mod/
  .claude-plugin/plugin.json
  hooks/hooks.json
  hooks/register.js
```

A types file becomes necessary only when the mod uses `$.state` or adds a namespace to the mods API, and test files are optional. A simple mod can consist of just these three files.